A podcast producer, Dana, records panel discussions over Zoom and wants each guest's voice on a separate track for editing. Her developer also needs the camera of the host alone, whoever happens to be talking.

Zoom RTMS, which sends meeting media from a server to a client, covers these choices with the `MEDIA_DATA_OPTION` enum. The RTMS data types reference in the Zoom plugin for Claude (anthropics/knowledge-work-plugins) gives two options for audio and two for video.

`AUDIO_MIXED_STREAM`, value 1, delivers all audio combined, while `AUDIO_MULTI_STREAMS`, value 2, delivers per-participant audio. Dana's separate tracks call for 2. On the video side, `VIDEO_SINGLE_ACTIVE_STREAM`, value 3, is the active speaker's video, and `VIDEO_SINGLE_INDIVIDUAL_STREAM`, value 4, is the video stream of one manually selected participant. To stay on the host, the developer uses 4 and selects that participant. Value 0 is `UNDEFINED`.